**Q: Someone added Claude to our #support channel in Slack. Do I have to register that channel in the Claude Tag settings before I can give it extra access?**

No registration is needed. Any Slack channel that Claude was added to shows up on the **Channels** tab of the Claude Tag admin settings automatically, listed under its workspace. The row may not read "support", though: it shows the name an admin gave the channel's page, the channel's name in Slack, or the raw channel ID.

The channel already inherits the bundles (Claude Tag's sets of access) that apply to **Slack** and to its workspace. To give it more than that baseline, open the channel's page and add bundles with **Add > Bundle** under **Claude's access**.